A finance systems analyst, Ravi, sees one spend figure for the engineering group's use of unified Claude, the Claude Enterprise experience that merges chat and Claude Cowork. His director wants to know how that figure relates to simple conversations versus longer delegated tasks.

Ravi combines three feeds. The Analytics API's usage and cost data (beta) gives the group's total on the unified line, "Chat and Cowork unified", by member and day. The Analytics API's activity data takes the same members and days and splits them into chat and sessions, where sessions cover the cloud sessions that run agentic work and the Cowork desktop app. OpenTelemetry then supplies an estimated cost for each request in a cloud session. He finishes with the group's total, how its activity splits, and an estimate for the sessions within it. The Primary Owner alone can turn on the Analytics API and create the key Ravi needs.